**Seeing Claude Code metrics in the console**

To find out whether Claude Code is producing metrics when none reach Prometheus or Grafana, a user can print them to the console first. Two environment variables are exported, one choosing the `console` exporter and one setting the export interval to `1000`, and then a test prompt is run:

```bash
export OTEL_METRICS_EXPORTER=console
export OTEL_METRIC_EXPORT_INTERVAL=1000
claude -p "test"
```

The expected result is visible metric output in the console. This procedure comes from `troubleshooting.md` in Anthropic's `anthropics/claude-code-monitoring-guide` repository.